# International transfers in the claude-for-legal DPA review

Anthropic's claude-for-legal repository includes a privacy-legal plugin, and one of its skills, dpa-review, checks a Data Processing Agreement (DPA) against a team's playbook of negotiating positions. When the DPA contemplates moving data across borders, the skill adds a research task. It instructs Claude to research the currently operative transfer mechanism requirements for every applicable corridor, where a corridor is a pairing of an origin jurisdiction with a destination jurisdiction.

Each origin/destination pair gets its own analysis, made up of five findings:

1. The regime that applies.
2. Whether any adequacy decision is in force.
3. Which transfer mechanism is required or available.
4. Whether a transfer impact assessment or an equivalent is required.
5. What supplementary measures may be needed.

For the third finding, the skill offers examples of mechanisms: Standard Contractual Clauses (SCCs) with their applicable version and module, the UK Addendum or IDTA, BCRs, and derogations.

The research carries an evidence standard. Claude is told to cite primary sources with pinpoint cites, and the skill names four kinds: the regulation, the Commission decision, regulator guidance, and controlling case law. It must also verify that these authorities are current. The skill's stated reason is that adequacy decisions, SCC versions and required supplementary measures change through new Commission decisions, court rulings and regulator guidance. Where uncertainty remains, the instruction is to flag it for attorney verification.